**Claude Desktop hit a download error during SSH setup. I figured the remote host needed internet access, so I've been looking at its firewall. Wrong place?**

Yes, look at the device instead. In Claude Desktop SSH remote sessions, download errors mean that the device running Claude Desktop couldn't download a component. The message says which one: `(server binary)` is the remote server, and `(cli archive)` is the engine.

If your network blocks `downloads.claude.ai`, allow it. When that isn't possible, you can install Claude Desktop with the offline installer, but this alternative applies only if your SSH hosts run Linux on x64 or arm64.